**Quick way to see which plugins are turned off without leaving my Claude Code session?**

In an interactive terminal session, type:

```text
/plugin list --disabled
```

`/plugin list`, or its alias `ls`, prints the plugins you installed from marketplaces directly in the session, showing each one's version, scope and status. Adding `--enabled` or `--disabled` narrows the output to that state. You may see an entry marked `run /reload-plugins to apply`. That label means the plugin's enabled or disabled state hasn't taken effect in the session yet, and `/reload-plugins` applies such pending changes without a restart.